The thread stream endpoint of Claude Managed Agents (beta) ends in `/threads/{tid}/stream`, where `{tid}` is the thread's ID, and it delivers events for that one thread of a session. Its full form is:

```
GET /v1/sessions/{sid}/threads/{tid}/stream
```

Each request to it has to carry the managed-agents beta header. Thread endpoints are beta-gated, which means that they do not exist for a request lacking the header. Such a request is answered with a 404, the same status that a wrong path or a wrong ID produces.